A finance manager at a growing furniture importer keeps her company's books in Arfiti and already uses Claude for drafting and analysis. She wants to know whether the two can work together, so that she can handle her finance system from a Claude conversation.

The answer is the Arfiti plugin, listed in the Claude marketplace at claude.com/marketplace/plugins/arfiti with an "Add to Claude" button. The plugin puts the Arfiti finance system inside Claude. According to its listing, the package contains the Arfiti connector, an operating guide to the connector's tools, and the procedures that Arfiti's own agents follow. It also covers financial reports, budgets, cost allocation, migration from another system and country setup. For the manager, this means one plugin supplies both the link to Arfiti and the working procedures for using it.